**`SendMessage` and `ListAgents` in Claude Code 2.1.248**

`SendMessage` and `ListAgents` provide cross-session messaging in Claude Code. Version 2.1.248 added this messaging between sessions on the same machine on Bedrock, Vertex and Foundry, and when telemetry is disabled. That release also changed what a subagent sees after calling `SendMessage` on another session: the result now notes that any reply is delivered to the parent session's conversation, not to the subagent.